A parent who maintains the website for a youth football league gets about ten free minutes between dinner and bedtime stories. She needs the registration form to validate birth dates, but she can't sit and watch an assistant work, and she worries that closing the browser tab would stop everything.

A Claude Code cloud session, meaning a Claude Code session that runs on cloud infrastructure, is built for delegating tasks without active supervision. She selects the league's GitHub repository, describes the validation she wants, and Claude works on it in the cloud. Once Claude Code has started on the task, she can leave the page completely and Claude continues. Her ten minutes go into writing a clear description, and she comes back to review the changes when the kids are asleep.